Say you add three repositories to a Claude Tag Bundle and the call fails because GitHub failed or refused Claude's requests, or because a check by Anthropic didn't complete. Some of the three, or all of them, may have been stored anyway. Fetching the list shows what happened, and anything still missing can be retried with exponential backoff and a cap on attempts, since certain causes persist. The Claude Tag API, in beta for Claude Enterprise organizations only, reports this failure as `503`.